**Controlling data volume in Claude financial analysis**

Controlling data volume means keeping financial requests to Claude within a scope that it can process efficiently and present in digestible form. The general guideline has three parts:

- Limit requests to 3-5 companies for detailed analysis.
- Ask for specific line items rather than entire financial statements.
- Use date ranges that match the analytical need rather than all available history.

Scope matters particularly when several companies or extended time periods are involved.